A language school runs forty Zoom classes at the same hour, and Sofia, its infrastructure engineer, asks whether one copy of the recording bot can sit in all of them and how much hardware to budget.

It cannot. According to the meeting-bots guide in the partner-built Zoom plugin for Claude, an SDK limitation means one bot instance per meeting. Forty simultaneous classes therefore need forty instances. The guide recommends container deployment on Kubernetes with 1 pod per bot, so each meeting's bot runs in its own pod. For resource allocation, it recommends 2-4 GB RAM and 1-2 CPU cores per bot. Sofia sizes her cluster by multiplying those per-bot figures by the number of classes that run at the same time.